**`trigger_invalid_params` and reproducing the `-32602` panels**

`trigger_invalid_params` is a tool in the MCP Inspector's test config `test-servers/configs/xmcpheader-modern-http.json`. Calling it produces the **Invalid Parameters** panel, one of two panels the Inspector shows for a `tools/call` rejected with `-32602`. The other panel, **Unknown Tool**, needs no special tool: call any name absent from the server's `tools/list`. After cloning the Inspector repository and building the test servers, run this from the repo root:

```bash
node test-servers/build/server-composable.js --config test-servers/configs/xmcpheader-modern-http.json
```